A consultant closed out a client project months ago and archived its workspace. Ordinary updates to the firm's trace export kept working, but today her attempt to recreate the export from scratch fails.

The cause is a rule in `anthropic_beta_telemetry_destination`, the OpenTelemetry destination resource of the Anthropic Terraform provider (public beta). Its `workspaces.include` and `workspaces.exclude` attributes each hold `workspace_ids`, the list of workspaces that the destination covers or skips. An archived workspace can't be added to either list. A workspace that was already on the list can stay there after being archived, which is why her configuration kept working. A replacement of the resource, however, fails for as long as that workspace appears in the configuration.

She removes the archived workspace's `wrkspc_...` ID from `workspace_ids` and then runs the replacement again.